**Does the Zoom plugin for Claude say anything about putting a language model behind a Team Chat bot?**

Yes. The partner-built Zoom plugin, kept in the GitHub repository anthropics/knowledge-work-plugins, has a team-chat skill that includes an example titled LLM Integration. It describes using an LLM (a large language model) to interpret what a user intends from their Zoom Team Chat messages. Once the intent is understood, the integration either calls Zoom APIs or responds to the user with rich message cards. The example lives at `partner-built/zoom-plugin/skills/team-chat/examples/llm-integration.md`, and it points to a Chatbot Setup page (`chatbot-setup.md`) as one of its implementation references.